**In what order should my handler do things when a schema-constrained response from Claude arrives? Right now I parse inside a try/catch and log whatever fails.**

Read the stop reason first, and parse second. The stop reason tells you why Claude's response ended, and with structured outputs (`output_config.format`) two situations can end it early: a refusal, or reaching the token limit. Either can leave you without the complete JSON object that you asked for. Branching on the stop reason lets you tell those cases apart, whereas a caught parse exception only reports that the text didn't parse.

When you stream the response, the same rule holds: check the stop reason in the `message_delta` event before you use the output.